Because GitHub's OIDC discovery document and JWKS (its JSON Web Key Set) are public, the Anthropic federation issuer for GitHub Actions needs only a name, the issuer URL and a mode for the keys. After a key rotation on GitHub's side, Anthropic refreshes its copy with no action from you. In Workload Identity Federation for the Claude API, this arrangement is discovery mode, selected with `"type": "discovery"`:

```json
{"name": "github-actions", "issuer_url": "https://token.actions.githubusercontent.com", "jwks": {"type": "discovery"}}
```